# Worked Example: From Task to File List in Claude Managed Agents

An analyst has a Claude Managed Agents `agent` on `claude-sonnet-5-5`, an environment `env` (the container template), and an uploaded file `dataset`. She wants revenue by region, using the Python SDK.

She first creates a session, which ties the agent to the environment and the mounted file. Giving both `id` and `version` reuses her existing versioned agent.

```python
mount = "/mnt/session/uploads/sales_data.csv"
session = client.beta.sessions.create(
    environment_id=env.id,
    agent={"type": "agent", "id": agent.id, "version": agent.version},
    resources=[{"type": "file", "file_id": dataset.id, "mount_path": mount}],
    title="Sales analysis",
)
```

The task travels separately, as a `user.message` event. Once it is sent, the agent begins working immediately.

```python
prompt = f"Analyze revenue by region in {mount}. Write report.html to /mnt/session/outputs/."
client.beta.sessions.events.send(
    session.id,
    events=[{"type": "user.message", "content": [{"type": "text", "text": prompt}]}],
)
```

Next she follows the event stream, branching on `ev.type`. An `agent.message` carries text blocks, and both tool-use events expose `ev.name`. She returns on idle and raises on termination, which means the session stopped before it went idle.

```python
def wait_for_idle(session_id: str) -> None:
    for ev in client.beta.sessions.events.stream(session_id):
        t = ev.type
        if t == "agent.message":
            for block in ev.content:
                if block.type == "text":
                    print(block.text)
        elif t in ("agent.tool_use", "agent.mcp_tool_use"):
            print(f" [{ev.name}]")
        elif t == "session.status_idle":
            return
        elif t == "session.status_terminated":
            raise RuntimeError("Session terminated before going idle.")

wait_for_idle(session.id)
```

Finally she lists the session's files. Because the Files API is a separate beta feature, `scope_id` needs the Managed Agents beta header as well.

```python
outputs = client.beta.files.list(scope_id=session.id, betas=["managed-agents-2026-04-01"])
```